**`message_delta` and the tripwire test**

`message_delta` fields are copied by hand in the stream accumulators of the Claude SDKs, the code that builds up a message from a stream. A missed field is dropped quietly, so the list of fields needs a tripwire test. When codegen adds a field, a contributor handles it for stable and for beta, and then updates the tripwire. The anthropic-sdk-rust CLAUDE.md lists this among the SDKs' shared rules.